A judge model that writes about XML tags inside an XML verdict can produce output that a strict parser rejects. This happened in the Claude Cookbook's retrieval augmented generation (RAG) guide of July 2, 2024, where Claude 3.5 Sonnet graded answers in the recorded run. On one question its explanation contained tag names that were opened but never closed, as in this shortened form:

```xml
<explanation>... using tags like <thinking> and <answer> ...</explanation>
```

For that question the evaluation logged "XML parsing error: mismatched tag" at line 9, column 2.